Rewriting the system prompt halfway through a Claude API session has a cost: the prompt cache is invalidated. An operator who wants to add a rule at turn twenty, have it read as an operator-authority instruction rather than user text, and keep the cached prefix can leave the system prompt alone. On models that support it, the new rule goes at the end of `messages[]` in a `{"role": "system", ...}` entry, known as a mid-conversation system message. No beta header is involved.